How much room should a reply get when the answer is only a few lines of JSON? A developer at an orchard's picker-bonus app first chose a tight limit and saw replies cut off. He then considered an enormous limit to be safe.

The app has Claude Sonnet 5.5 apply bonus tiers using structured outputs, the Claude API feature that returns JSON matching a schema. The limit is `max_tokens`, and thinking counts toward it even when thinking content isn't returned. It therefore has to fit both the thinking and the JSON.

There is a ceiling too. At `low` and `medium` effort, the setting that governs how much the model thinks, Claude Sonnet 5.5 occasionally keeps thinking until it hits the limit. Set `max_tokens` no higher than the amount worth spending on one attempt. When `stop_reason` is `"max_tokens"`, treat the response as failed and retry.